Whether forward proxy setup for a Claude Enterprise MCP tunnel involves any network policy values depends on one choice: using the Helm chart's egress policy or not. Without it, omit the `networkPolicy` block from `values.yaml`. With it (`networkPolicy.egress.enabled: true`), the policy needs the IP ranges and the port of the forward proxy, which carries the stack's connections to Anthropic. Supply them through the `anthropic` key, for example `anthropic: {port: 3128, cidrs: [10.20.0.15/32]}`.